`IMeetingBOController` is the breakout rooms controller of the Zoom Windows Meeting SDK, located at Level 2 under `IMeetingService` in the SDK's tree of singletons. The Zoom plugin's singleton hierarchy guide (in Anthropic's knowledge-work-plugins repository) lists five Level 3 helpers beneath it: `IBOCreator`, `IBOAdmin`, `IBOAssistant`, `IBOAttendee` and `IBOData`. Its getter method is `GetMeetingBOController()`. Creating breakout rooms follows this path:

```
IMeetingService → IMeetingBOController → IBOCreator
```